How much access will each role get? A water utility's infrastructure team asks this before letting an outage-reporting chat vendor, whose product runs on Claude, connect the utility's own Amazon S3 bucket. One engineer adds that he might lift the trust policy into the team's existing templates.

The first request has a ready answer. For Enterprise Frontier Safeguards (EFS), Anthropic's documentation prints the seven-role CloudFormation template and the Terraform file, showing each role's full policy, so the team can read them closely.

The engineer's idea is ruled out. These copies are for review only: they must not be deployed, and no trust policy should be copied from them. Both files have headers that explain how to deploy, and the rule holds anyway. The utility runs only the file from the Create in AWS step of the **Connect storage** dialog box.